When denying a tool call in a Claude Managed Agents session, you can explain the refusal to the agent. Pick **No, and tell the agent why** rather than a plain **No** or **Yes**, and type the reason. These options appear at the **Allow tool call?** prompt in `ant beta:sessions connect` (ant CLI 1.32.0 or later). Your text travels in `deny_message`, and the event that carries the decision is `user.tool_confirmation`.